**Declaring long-lived Claude Managed Agents setup in Terraform**

Some parts of a Claude Managed Agents setup are made once and persist from one session to the next: agents, environments, vaults and their credentials, skills, memory stores and their documents, and deployments. To manage them as Terraform code, use the Anthropic Terraform provider, which places them in whichever workspace it is acting in. The matching resource types, in the same order, are `anthropic_beta_agent`, `anthropic_beta_environment`, `anthropic_beta_vault` and `anthropic_beta_vault_credential`, `anthropic_skill`, `anthropic_beta_memory_store` and `anthropic_beta_memory`, and `anthropic_beta_deployment`. Every `beta_` type among them is backed by a beta API.